**Study notes: organizational knowledge in the Claude Enterprise plan**

Anthropic's September 10, 2024 announcement of the Claude Enterprise plan described several ways of bringing an organization's knowledge to Claude and putting it to use.

**Room for documents.** The plan's context window, which sets how much material Claude can consider at once, was expanded to 500K. By Anthropic's comparison, that is equivalent to medium-sized codebases, to hundreds of sales transcripts, or to dozens of documents of 100+ pages. Anthropic said that taking in this knowledge is what enables Claude to provide deep, function-specific guidance.

**Connections to data sources.** Anthropic was building native integrations to link Claude to customers' most important data sources, so that its assistance would be more relevant and insightful. GitHub, introduced with the plan, was the first of them.

**From idea to output.** Anthropic claimed that pairing expanded context windows with two Claude features, Projects and Artifacts, turns Claude into an end-to-end solution. Its examples were engineers connecting codebases to troubleshoot errors and find optimizations, marketers turning market trends into a campaign, and product managers uploading specifications so Claude can build an interactive prototype.

**One customer's practice.** Caleb Kruse, Chief of Staff at Midjourney, called Claude "an incredible virtual collaborator" for the company. Kruse said Midjourney uses Claude for everything from summarizing research papers, to Q&A with user feedback notes, to iterating on its moderation policies.